**Q: A teammate reviewing our Claude Messages API code says the token limit is the only early exit that matters when tools run in the background. True?**

No. The `refusal` stop reason also ends an async tool loop early, just as `max_tokens` does, so code that runs async tools (slow tools that work in the background and report later) should handle both.

Calls can still be running when the loop stops. Anthropic's Python example puts cleanup in a `finally` block, where `run_loop` and `end_running_calls` are the program's own functions:

```python
try:
    run_loop()
finally:
    end_running_calls()
```

The cleanup function adds unsent final results to `messages`, stops the background work, and closes each running call with a `tool_result` whose `status` is `"failed"`. Save `messages` right afterward if you plan to send the conversation again.